Rafael has rewritten his incident agent's instructions three times. The answers still list databases, networks and traffic as possible causes without choosing one, and he cannot tell whether the incident is unclear or his wording is weak.

He is working in the SRE / Incident Response Agent breakout of Anthropic's agent-sdk-workshop repository, and there the incident is not unclear. The mock checkout incident is designed to be solvable along one path: deploy → error spike → runbook RB-001 → rollback recommendation. The exercise tests the system prompt, meaning the standing instructions given to the agent. A prompt succeeds when the agent finds that path and commits to it. It falls short when the agent hedges and says "could be many things." Rafael should therefore keep revising the system prompt and check each run for RB-001 and a rollback recommendation.